**Q: Am I right that config overrides in the beta Messages API's computer toolset for Claude are defined per mouse action, each with its own type?**

You are. Individual mouse actions in the computer toolset each have an object that holds that action's config overrides. The pairings include:

- `left_mouse_down` uses `BetaComputerLeftMouseDownConfig`
- `left_mouse_up` uses `BetaComputerLeftMouseUpConfig`
- `middle_click` uses `BetaComputerMiddleClickConfig`
- `mouse_move` uses `BetaComputerMouseMoveConfig`
- `right_click` uses `BetaComputerRightClickConfig`

In each of these names, the action appears in capitalized words between `BetaComputer` and `Config`. These objects are separate from the input types, such as `BetaComputerMouseMoveInput`, which describe the `input` of a tool call.